**Argument edge cases in the plugin-dev testing guide**

`testing-strategies.md`, a reference file in the command-development skill of the plugin-dev plugin (GitHub repository anthropics/claude-plugins-official), recommends running a Claude Code slash command with awkward arguments. It starts with empty arguments, then moves on to values containing spaces, dashes, underscores, slashes and double quotes nested inside single quotes. In the examples, `/cmd` stands for the command being tested.

```bash
> /cmd ""
> /cmd '' ''
> /cmd "arg with spaces"
> /cmd arg-with-dashes
> /cmd arg_with_underscores
> /cmd arg/with/slashes
> /cmd 'arg with "quotes"'
```